Twenty lookups done the traditional way mean 20 separate model round trips. Put the same lookups in one script, and no new sampling of the model happens between them, which shortens the overall wait. The saving applies to calls made inside a single code execution. On the Claude API this mechanism is programmatic tool calling, supported on models such as Claude Sonnet 5.5 and dependent on the code execution tool at version `code_execution_20260120` or later.